A two-person infrastructure team at a small design agency wants to save effort. Instead of scheduling a separate machine for each coding session, Hannah plans to start the worker process right on the box that hands out the work.

In a Claude Code self-hosted environment (public beta on Team and Enterprise plans), that box is the orchestrator host. The orchestrator runs a `spawn-runner` hook to start runners, the processes that execute cloud sessions, on demand. Hannah should know what her shortcut means: a runner that the hook starts itself runs its sessions on the orchestrator host, and that host holds the environment secret. The alternative is for the hook to submit the runner as a workload to her platform, such as a Kubernetes Job or a VM, and exit 0 once the submit succeeds.